**What comes back after deleting a skill version in the Claude API**

After a skill version is deleted successfully with `DELETE /v1/skills/{skill_id}/versions/{version}`, the Claude API answers with status 200 and a small JSON body. The body states the type of the deleted object and gives the deleted version's ID twice, once in `skill_version_id` and once in the deprecated `id` field:

```json
{"id": "id", "skill_version_id": "skill_version_id", "type": "skill_version_deleted"}
```

This three-field response from the Delete Skill Version endpoint is called a `DeletedSkillVersion` object.